Four is the budget of prompt-cache markers that one Claude API request can spend. Where they go is flexible: a tool definition, a system text block, or a message content block of type `text`, `image`, `tool_use`, `tool_result` or `document`. Each marker is a `cache_control` breakpoint, the point up to which the prompt prefix is cached, and any content block can hold one as long as the request stays within the maximum of 4.

```json
"cache_control": {"type": "ephemeral"}
```